**Q: I've always enabled subagents in the Claude Agent SDK with the `Task` tool. A colleague's Python code says `"Agent"` instead. Is one of us wrong, and is my code going to break?**

Neither of you is wrong, because the two names refer to the same tool. The tool that lets a main agent delegate work to subagents was named `Task` before claude-agent-sdk 0.2 and is now named `Agent`. The old name `Task` is still accepted, so your existing code doesn't have to change to be valid.

With the current name, the Python options look like this:

```python
from claude_agent_sdk import ClaudeAgentOptions

options = ClaudeAgentOptions(
    model="claude-opus-5-5",
    allowed_tools=["Agent"],
    cwd="chief_of_staff_agent",
    setting_sources=["project", "local"],
)
```

When an older example or activity log mentions `Task`, read it as the Agent tool under its earlier name.